**I tried `page=2` on `GET /v1/organizations/tunnels` because I figured pages were numbered. How is paging supposed to work?**

The `page` query parameter on this Anthropic Admin API endpoint takes an opaque cursor, not a page number. Omit `page` to fetch the first page of MCP tunnels. Each response has a `next_page` field; pass its value unchanged as `page` in the following request. Stop when `next_page` is `null`, which means there are no more results.

```bash
curl "https://api.anthropic.com/v1/organizations/tunnels?page=page_MjAyNS0wNS0xNFQwMDowMDowMFo=" \
    -H 'anthropic-version: 2026-10-21' \
    -H 'anthropic-beta: mcp-tunnels-2026-05-19' \
    -H "Authorization: Bearer $ANTHROPIC_API_KEY"
```

The cursor shown is an example, so use the one from your own previous response. The endpoint is deprecated, and new integrations should use `/v1/tunnels` on the Claude API.